**The `scaffold failed` error**

`scaffold failed` is the error `claude plugin eval` (Claude Code v2.1.269 or later) reports when a case's scaffold script, the Bash file named in `context.scaffold_script` that seeds the workspace, exits with a non-zero status or runs longer than 120 seconds. The affected run scores 0. Keep the script to creating files and git state, since any project configuration it writes isn't loaded for the run.